A museum's software engineer has frames of an exhibit tour ready in memory, but she cannot find the object that actually pushes them into the meeting. She has been searching for a way to create one.

She does not create it; the SDK hands it to her. In the Zoom Meeting SDK for Windows, the virtual camera interface `IZoomSDKVideoSource` receives an `IZoomSDKVideoSender` through its `onInitialize` callback, and the class stores the pointer for sending frames later. The Zoom plugin for Claude (anthropics/knowledge-work-plugins) shows this in its send-raw-data example, which resets the pointer to `nullptr` in `onUninitialized`:

```cpp
void onInitialize(IZoomSDKVideoSender* sender,
                  IList<VideoSourceCapability>* support_cap_list,
                  VideoSourceCapability& suggest_cap) override {
    video_sender_ = sender;
}

void onUninitialized() override {
    video_sender_ = nullptr;
}
```

The example's frame loop runs only while `video_sender_` is non-null.